# How to continue an old Claude Sonnet 4.6 chat in Claude

These steps are for people on the Free, Pro, Max, and Ultra plans, where Claude Sonnet 4.6 left the model selector in Claude on December 8, 2026.

**Find the chat.** Conversations held with Sonnet 4.6 are still in your account. Nothing was deleted when the model was removed from the selector.

**Know what happens when you reply.** As of December 8, 2026, a Sonnet 4.6 chat moves to Claude Sonnet 5.5 or to your default model as you continue it. The move is not automatic for every chat, task, or scheduled task, and Anthropic recommends that you choose Sonnet 5.5 yourself in each one.

**Pick the model.**

1. Click the model name shown next to the send button.
2. Choose Sonnet 5.5 or another model. If the one you want isn't listed, click "More models" to see additional options.

**Send your next message.** A model change in a chat applies starting with Claude's next response. You can make the change at any point in the conversation, so there is no need to begin a new chat in order to use a different model, and you can switch again later.

**Repeat for tasks.** Go through your tasks and scheduled tasks and choose Sonnet 5.5 in each, since some of them may not have switched on their own.

**Keep a copy if you want one.** You can export your Claude data at any time to hold your own copy of your chats, including those made with Sonnet 4.6.